A support lead named Tomás types the same reminder to Claude in Slack every morning: file bugs in the team's tracker and use the team's naming style. He also wants to add "never delete records" and treat the matter as settled.

The reminder belongs in Claude Tag's custom instructions, which are standing guidance that Claude reads in every session in a scope. Each scope (all of **Slack**, one workspace, or one channel) can carry its own, and team conventions or where to file tickets are typical content.

The prohibition needs a different tool. Custom instructions are read ahead of the conversation and take priority in practice, but they are guidance, not an enforced guardrail. Tomás should not rely on them to stop deletions; blocking an action is a job for access controls.